A solo developer has written a plugin for drafting real-estate listings, and his customers use Claude in different apps. He has drawn up a plan with one row per app, expecting to package and submit the plugin separately for each.

The plan can shrink to one row. A listing in Anthropic's directory, the catalog of plugins and connectors that people browse inside Claude, is submitted once through the developer portal at claude.ai/directory/manage. That single listing then appears across Claude's apps. One condition applies: it shows up in each app that supports what the plugin contains. The components he puts in the bundle, such as skills, commands, agents, hooks or MCP server references, therefore determine where it appears. He should check component support by app before promising customers a particular one.